`anthropic-version` and `anthropic-beta` are the two optional headers of the Claude API's beta Claude Tag Attach Bundle endpoint, which attaches a Bundle to a Slack channel or workspace. The first is a string and the second is an array of `AnthropicBeta` values. The endpoint's curl example sends both and authenticates with a bearer token taken from the `ANTHROPIC_API_KEY` variable:

```bash
-H 'anthropic-version: 2026-10-21' \
-H 'anthropic-beta: experimental-claude-tag-2026-10-21' \
-H "Authorization: Bearer $ANTHROPIC_API_KEY"
```